**Identifying which thread to list on Amazon Bedrock**

Two string values in the URL select the thread whose events you want from Claude Managed Agents on Amazon Bedrock. The first names the parent session, and the second names the thread itself. With shell variables, the path of the beta List Session Thread Events call looks like this:

```
/anthropic/v1/sessions/$SESSION_ID/threads/$THREAD_ID/events
```

The value after `sessions/` is the `session_id` path parameter, and the value after `threads/` is the `thread_id` path parameter.